**`id` on a Compliance API local session**

The `id` field is the local session identifier in the Claude Compliance API. It starts with the prefix `clls_` and is unique within the parent organization. Treat the value as an opaque string, meaning that you store it and pass it along without parsing it, because its format may change without notice. An abbreviated example from a response:

```json
"id": "clls_eyJ2IjoxLCJvIjoiOWEx…"
```